**If the running result and the final result sit in two back-to-back `user` messages, they count as separate, right?**

They don't. The Messages API merges consecutive `user` messages, so an extra `user` message puts nothing between the two results. With async tools, where a call is first answered with `status: "running"` and gets another `tool_result` later, two results for the same call need a response from Claude between them.

Suppose a build completes while your request with the running result is still in flight. Hold on to the build's output until the response to that request comes back, and then include it as a late result, with the original `tool_use_id`, in the message that follows that response.